A genealogy website's developer is writing rules for a tool that matches Anthropic access events from two places. His draft assumes that events show up within minutes and that both places update at the same instant.

Neither assumption fits Access Transparency. An event reaches the Compliance API Activity Feed within 2 business days of the access. The transparency log (beta), the append-only signed record of those events, accepts an event only when it has become eligible to be served, so reading the log never gives an early look.

The order after that is fixed: the entry is written to the log first, and then the feed serves the event. For a brief time the log can hold an entry whose event is not yet on the feed. The matching tool should treat that gap as normal and not report a discrepancy.